A market-research firm continues thousands of saved interview-analysis conversations overnight through Message Batches on Claude Opus 5.6. Its pipeline shortens earlier messages before resubmitting them. No batch item reports an error, so the developer assumes the shortening is harmless.

That silence proves little. Claude Opus 5.6 applies a prefix check: when a thinking block is sent back, the API verifies that the `system` prompt, `tools` and messages before it are unchanged. A regular Messages API request that fails returns a "bound to a different conversation" 400 error by default. A Message Batches item behaves differently: by default it gets no error, and the API can drop the failing thinking blocks instead.

The firm's items may therefore be losing thinking blocks unnoticed. To avoid that, the pipeline should keep each conversation append-only, and the developer can run the prefix check test on Claude Opus 5.6 to find remaining edits.